**Tool search vs. Skills on the Claude API: same thing?**

They have the same goal but apply to different material. Both help an agent scale by keeping the fixed context small and loading detail on demand. Tool search does this for tool schemas: Claude searches a large tool set and loads only the definitions that the request needs. Skills do it for instructions: each skill is a folder with a `SKILL.md` file, its description stays in context by default, and Claude reads the whole file when the task requires it. Choose by what is growing. If the number of tools is the burden, use tool search. If task-specific instructions are piling up, move them into Skills.